**Local Claude Code and Cowork usage in project reports**

Claude Code and Cowork, when run on someone's own computer, don't always contribute to a project's row in the Usage and Cost Analytics API. Some of that usage has no project ID in a report grouped by project and project tag if it's for a project that the person can't open. Possible reasons are that the project was deleted, sits outside your organization, or is private to another person. The reports are in beta under the header `analytics-usage-cost-2026-08-24`.